**Stopping a process without matching Claude Code**

A short substring can match more than the process you meant to stop, and on Linux Claude Code refuses a `pkill` command whose pattern catches the Claude Code process. Making the pattern specific solves this, for example by giving the full path of the target binary. When the processes to stop were started by the current shell, restrict the match to that shell's children by adding `-P $$`:

```bash
pkill -P $$ <pattern>
```